`/config` opens Claude Code's settings, and two of the things it controls concern how the terminal looks and handles typing. You can set light or dark mode there. You can also switch to Vim keybindings: run `/config` and go to Editor mode, the entry where Vim keybindings are enabled.